**`Couldn’t show the new key` and other host key error cases in Claude Desktop**

`Couldn’t show the new key` is a Claude Desktop message that sends you to a terminal: check the machine's SSH host key there, with `ssh` on your computer. The same step applies when the host key error offers no button, command or setting, and when Desktop refuses the key a second time. A different case is an error that names a command or a setting. There you do what Desktop says, while trusting a key only if its fingerprint matches the machine's own.